Six services share one repository at a car-rental company, and they share one version of Anthropic's TypeScript package too. The team adding a damage-claims agent wants staff to sign off before any deposit is withheld, and it has to tell the other teams exactly which version it needs.

The answer is `@anthropic-ai/sdk` 1.19.0 or later. The team plans to use the reference custom tool loop for Claude Managed Agents (under `client.beta.sessions`), and 1.19.0 is the first version with permission policies on custom tools, meaning tools that the client runs for the agent.

Each `agent.custom_tool_use` event is handled by its `evaluated_permission`. On `allow`, the client runs the tool. On `ask`, it gets a person's answer and sends a `user.tool_confirmation`. On deny, the client does nothing, because the server answers the call itself. The shared dependency has to be raised before the loop is adopted.